While rebuilding its product to be the SaaS (software as a service) that AI finds easiest to use, freee has put out an official open-source software (OSS) release. That release is called freee-mcp. The thinking behind its design was explained at Code with Claude, where freee Co-Founder and CAIO Ryu Yokoji walked through the freee-mcp design philosophy during his session.